**Proxied events on the primary thread and their limits**

The primary thread of a Claude Managed Agents (beta) session, meaning its session-level event stream, receives critical events proxied from the other threads. It does not show a subagent's full activity. A specific agent's reasoning and tool calls are investigated on the session thread associated with that agent, in one of two ways: stream `/v1/sessions/{session_id}/threads/{thread_id}/stream`, or list the thread's past events.